**Staging's fingerprint shows it no longer uses our old CA. Who do I message to revoke it on the Claude Enterprise MCP tunnel, and is that one result sufficient?**

Message an Owner, which means someone with the Owner or Primary Owner role, but not yet. The staging result describes only the staging install. Print the fingerprint of the certificate authority (CA) on each remaining install as well, and match every value against **Certificates** on the tunnel's page.

Should production still use the old CA, its requests fail immediately on revocation and stay that way until an Owner adds the CA again or you replace it. For any install on a release before 3.0.0, ask your Anthropic account team for the fingerprint and revoke no certificate until you have it.